Prompt auditing means reviewing an application's prompts against the Claude model it runs today, then repeating the review every time the model changes. On Claude Platform it counts as a free win, a step that cuts spend without reducing quality. The audit is needed because each model generation responds to prompts differently, so a long-lived prompt gradually gathers text written for a model that the application has stopped using.